**Decision guide: Messages API or Managed Agents for domain-restricted web tools**

Suppose an application must keep Claude's `web_search` and `web_fetch` tools on a known set of hosts (`allowed_domains`) or away from certain hosts (`blocked_domains`). Three questions settle which Claude Platform API can carry those lists.

**1. Which platform hosts the application?**
On the Claude API, Claude Platform on AWS, and Claude Models on Google Cloud (Anthropic managed), both routes are open. Web domain restrictions are Available through the Messages API and in Beta through Managed Agents, and all models are covered either way. On Claude Models on Google Cloud (Google managed) and Microsoft Foundry, the Messages API offers the feature as Available for all models, and Managed Agents is not listed as a supported API for it. Teams on those two platforms should plan around the Messages API. The two Google Cloud offerings have similar names, so confirm which one is in use.

**2. Is a beta feature acceptable?**
The Messages API version has Available status, whereas the Managed Agents version is Beta. A team that avoids beta features should choose the Messages API.

**3. How long are the lists?**
Managed Agents caps every `allowed_domains` or `blocked_domains` list at 64 domains. That cap is one of the ways Managed Agents differs from the Messages API. A list of 40 hosts fits on a Managed Agents toolset entry, and a list of 90 does not.

Model choice does not break a tie, because every platform and API pairing that supports the feature supports it for all models.